Ravi's agent runs on a Node.js server, while the person who has to answer Claude's questions sits in a browser. He is unsure where to catch a question, how to hold things until the person clicks, and how to hand the choice back to Claude.

The AskUserQuestion HTML previews demo for the TypeScript Claude Agent SDK (anthropics/claude-agent-sdk-demos) solves this in the server's `canUseTool` callback, which fires when Claude calls `AskUserQuestion`, its tool for clarifying questions. The callback intercepts the call, forwards the question to the browser, awaits the user's pick, and then returns:

```ts
{ behavior: "allow", updatedInput: { questions, answers } }
```

The returned `updatedInput` carries both `questions` and the user's `answers`, and the SDK continues from there. In the demo, this callback lives in `server.ts`, and server and browser communicate over WebSocket. Ravi can follow the same order: intercept, forward, wait, return.